# Porting Guide: Writing an Inference Hooks Verifier in Another Language

Suppose a team has a Python AI security server, the HTTPS service that Anthropic calls for verdicts under Inference hooks (Claude Enterprise only), and wants to rewrite it. This is the core to reproduce, where `secret` is the `whsec_` signing secret, `body` is the request bytes, and `message_id`, `timestamp` and `signatures` come from `webhook-id`, `webhook-timestamp` and `webhook-signature`:

```python
key = base64.b64decode(secret.removeprefix("whsec_"), validate=True)
payload = f"{message_id}.{timestamp}.".encode() + body
expected = b"v1," + base64.b64encode(
    hmac.new(key, payload, hashlib.sha256).digest()
)
ok = any(
    hmac.compare_digest(expected, candidate.encode())
    for candidate in signatures.split()
)
```

**Pick a dependency level.** A standard library with HMAC is enough, so no third-party package is required. Signing follows Standard Webhooks, and that project publishes verification libraries for most languages.

**Get the untouched body.** Hash the bytes as received, before JSON parsing or re-encoding. This is one of the two details behind most verification bugs.

**Choose the standard base64 decoder.** This is the other one. The secret and the header signature both use the alphabet with `+` and `/`. A URL-safe decoder produces the wrong key whenever the secret includes either character, which is most of the time.

**Split the signature header.** It can hold several space-separated `v1,<base64>` values, each an HMAC-SHA256 of `{webhook-id}.{webhook-timestamp}.{raw body bytes}`. One match suffices.

**Find the constant-time comparison.** Python's is `hmac.compare_digest`, called on bytes because non-ASCII `str` input makes it raise.

**Allow two secrets.** Rotation cuts over immediately, yet requests signed with the previous secret keep arriving for roughly a minute, plus any in flight. The port should be able to accept both during that switchover.

The excerpt omits timestamp and key validation, which the port also needs.